**I'm new to message threads on the Claude API. If I use the SDK's thread helper, do I still have to set the beta header and strip my system prompt on later turns?**

No, the helper does both. Message threads are a beta Claude API feature that holds a conversation on the server briefly, so later requests carry only new messages. Every request that goes through the SDK thread helper gets the `message-threads-2026-08-12` beta header automatically. On the first turn, the helper sends a create request, which starts the thread. From the second turn on, it sends continue requests that contain just the new messages, with `system` and `tools` omitted. The thread retains the `system` and `tools` values from the create request, so they don't need to travel again.